Trading and execution is a front-office seat in the new operating model that Anthropic presents in its guide "The AI investment firm". According to the guide, the tasks Claude takes on at this seat are pre-market prep, parsing dealer runs and fill forensics. Pricing, hedging and the decision on when to step in are listed as staying with the team.